A shared link to a Claude Science result, such as a figure or table, displays a copy of the version that was shared. To update that copy, open the newer version and select **Share** again; the button may read **Shared**. When the result is a notebook file, its code is included, so check it for keys and passwords before sharing it.